The Admin API and the Analytics API let a Claude Enterprise organization work with project tags (codes such as `cost_code` attached to projects) from its own systems. The Admin API sets tags on projects, and the Analytics API's usage and cost reports return spend grouped by tag. Both APIs are in beta, so paths and names may change. API keys for them are created by the Primary Owner in Organization settings > Organization > API.